**My sync code treats any Compliance API 404 on a file or project as confirmation that it was deleted. Any holes in that logic?**

Yes, for the new projects experience, where there are two. First, a file ID obtained before the file's last save usually returns 404 even though the file remains. Second, the Compliance API doesn't return every project in the new projects experience, so a 404 can't show that the project or its files are gone.

The general rule is that a 404 naming a resource on a previously known ID usually means permanent removal. For files and projects in the new projects experience, don't record a deletion on the strength of a 404 alone.